The admin of an HR onboarding product has accepted the terms for Enterprise Frontier Safeguards (EFS), connected the company's storage bucket, and registered an encryption key. He now needs a home for customer traffic on Claude Platform and would like to set it up by clicking through a web page, without writing a script.

The Claude Console handles this. As an Organization Admin in the organization that carries customer traffic, he opens the Workspaces page at https://platform.claude.com/settings/workspaces and follows **Create workspace**. There he makes three selections:

1. **Enterprise Frontier Safeguards**.
2. The company's bucket, chosen for both storage settings.
3. The customer-managed key, which applies only because his company uses one.

Attaching that key is permanent. A company whose customers all hold their own key and bucket skips this workspace step, along with connecting a bucket.